**Checking a Grafana instance, token and configuration**

To learn which user or service account a Grafana request is authenticated as, call `GET /api/user`; for the token's current org, call `GET /api/org`. The default datasource and feature toggles are part of the instance config served by `GET /api/frontend/settings`. Database status and version can be read without any authentication from `GET /api/health`, which answers `{"database":"ok","version":"..."}`. All four appear under health and identity in the grafana-api skill reference of Anthropic's claude-tag-plugins repository.